The logic and reasonableness checks of `audit-xls`, a skill in the earnings-reviewer plugin of Anthropic's anthropics/financial-services repository, run at model scope. They flag revenue growth above 100% without explanation, margins outside industry norms, and terminal value above about 75% of DCF (discounted cash flow) enterprise value, which is a yellow flag. They also flag hockey-stick projections that ramp unrealistically in out-years, EBITDA compounding to absurd dollar amounts by Year 10, and edge cases where the model breaks at 0% or negative growth or negative EBITDA, or leverage goes negative.